A senior quant keeps a folder of published studies he has meant to test for months. Each one looks promising, but reproducing it always loses out to more urgent work.

Anthropic's guide "The AI Investment Firm" describes this situation directly: researchers used to put off replication until they had bandwidth to take it on. With Claude Code, the guide says, they receive a first pass the same day they hand over the paper. The handover is a PDF. Claude Code rebuilds the methodology on internal data, attempts to reproduce the result, runs out-of-sample and robustness checks, and writes a verdict with code ready for review. The guide's claim concerns a first pass, and the code still comes back for review. For the senior quant, a paper from the folder can get that first pass on the day he submits it.